The owner of a small bakery that caters office lunches agrees to start tracking her clients and orders, but she wonders where the records should be kept.

Under the crm-autopilot skill in Anthropic's Small Business plugin, Claude builds owners who have no CRM (a system for tracking contacts and deals) a lightweight one. Its default home is Google Sheets or Excel, because every owner can open it, share it and take it with them. Notion is an option when the owner already uses it; the skill rates it better for notes and worse for anything numeric. When nothing is connected, a local file still works. Claude is told to put the location question to the owner one time: "Ask once, then stop asking."